`supportsFastMode` is a field that an entry of the `inferenceModels` key can set in Claude Desktop's managed configuration. It was introduced in v20.10192.0, dated 2026-12-29, and it offers fast mode in Code. The field has one condition attached: when several `inferenceModels` entries name the same Claude model, the administrator sets `supportsFastMode` on every one of those entries.